Where and how content was made can explain why it shows no mark. If the platform used, the feature used, or the file type produced lacked support for a given kind of marking, the output may have no detectable mark of that kind, even though Claude generated it. The kinds in question are Claude's text watermark, which supported models embed in their text, and the Content Credential, signed C2PA metadata on supported files. An unmarked result in these cases does not mean the content was free of AI involvement.